The terminal value sanity check in Anthropic's dcf-model skill (anthropics/financial-services repository) compares terminal value with enterprise value in a discounted cash flow model. Terminal value should represent 50-70% of enterprise value. If the share is above 75%, the skill warns that the model may be over-reliant on terminal assumptions. If the share is below 40%, Claude is told to check whether the terminal assumptions are too conservative.